Gas Safe registered heating engineers, locksmiths, tilers, roofers and plasterers can all be looked up from within Claude, as can gardeners and landscapers, kitchen and bathroom fitters, painters and decorators, carpenters and joiners, handymen, builders, electricians and plumbers. These trades, and many more besides, belong to one UK network that Claude reaches through the Checkatrade plugin. Describing that network as trusted, and its members as vetted and reviewed, is the wording of the plugin's own listing.